`/copy` and `/plan` both gained options in Claude Code 2.1.72. In `/copy`, the `w` key writes the focused selection directly to a file and bypasses the clipboard, which is useful over SSH. `/plan` accepts an optional description argument, which enters plan mode and starts immediately:

```
/plan fix the auth bug
```